**Additional scopes in Agent Skills discovery**

A scope in Agent Skills discovery is a level at which an agent looks for skills. Project-level and user-level are the two that most locally-running agents scan, but they are not the only possibilities. An agent can also have organization-wide skills deployed by an admin, or skills bundled with the agent itself. Which set of scopes is right depends on the agent's deployment model.